**Q: I'm new to Managed Agents. Is there a way in C# to see everything that already happened in a session, and will I need a whole second set of event classes to parse it?**

There is a way, and one set of classes covers both. In the C# SDK, Claude Managed Agents (beta) exposes a session's past events through the events resource:

```csharp
var events = client.Beta.Sessions.Events;
var history = (await events.List(session.ID)).Paginate();
```

The items in this history have the same `.Value` types as events from the live stream. A `switch` on `.Value` that matches `BetaManagedAgentsAgentMessageEvent` or `BetaManagedAgentsSessionStatusIdleEvent` from `Anthropic.Models.Beta.Sessions.Events` therefore matches the same types in the history. Reading it is a standard part of reconnecting after a stream drops.